To decide which tests a given change needs, Anthropic looks at how tests performed in the past and how relevant they are to the packages involved. One deterministic component, the "listener," captures results from each continuous integration (CI) run; another, the "selector," consults that accumulated history and assigns tests to opened pull requests. The two have to remain in sync. Together they underpin the deterministic system Sachin Malhotra calls Anthropic's test impact analysis or test selection service.